**Q: Where does prompting fit in the 4D framework? None of the four Ds is "prompting."**

Prompting falls under Description. In the Claude Academy course "AI Fluency: Framework and foundations," Description is the competency concerned with communicating clearly with AI. It has three named forms: Product Description, Process Description, and Performance Description. The course teaches foundational prompting techniques along with them. The other three competencies of the 4D framework are Delegation, Discernment, and Diligence, so prompting is one part of one competency and not the entire subject of the course.